**I'm new to Managed Agents. I sent a message while the thread was waiting on a tool result, an error showed up, and the agent never reacted to what I wrote. When will it see it?**

Not before the thread gets its next input, if the error is the following kind. In a Claude Managed Agents session (beta) with async tools, an `exhausted` error from outside a model request can occur as the server starts running a thread again. `exhausted` is the type of `retry_status` on the `session.error` event.

If the thread was at `requires_action` and a call still waits on you, the thread goes idle with `requires_action` once more, and the agent's scripts, which make its tool calls, stay open. Whatever you had just sent, whether a message or an answer to a call, stays unread until another input reaches that thread.